A helper called `price_row()` has grown inside the test script for a Claude-powered greenhouse climate advisor. It holds hand-typed rates that someone must remember to update.

Under the `/claude-api build-eval` layout the helper can be deleted, since the runner never computes `cost_usd`. It records `model` and `usage` on each `results.jsonl` row, and cost is derived later. When the full viewer, the complete report tool, is on disk, the viewer does the derivation. Otherwise the cost is worked out at reporting time from current model prices, with cache writes charged at 1.25× the input price. Cache read pricing differs by model, so no single multiplier covers every case.

If the greenhouse app runs on a model missing from the full viewer's built-in price table, the developer adds a map to `.claude/hillclimb/<flow>/_state.json` in this shape:

```
prices: {model_id: {in, out}}
```